`tools` is an optional field of `AgentDefinition`, the TypeScript Agent SDK type that configures a programmatically defined subagent. It takes an array of tool names and makes those tools available to the agent. When `tools` is omitted, the agent inherits every tool available to subagents. Preloading Skills is a separate job: their names go in the `skills` field, which loads them into the agent's context.

```typescript
// Fields of AgentDefinition
tools?: string[];  // tool names
skills?: string[]; // skill names to preload
```